A single malformed item doesn't sink a whole list in an organization's Claude Code sandbox policy: from v2.1.283, the bad item is removed and the remaining items stay in effect. The outcome changes when nothing usable is left. If the value is something other than an array, or every item in it fails validation, the list has no effect whatsoever. These rules govern lists in the managed `sandbox` block that sit outside `credentials`, such as `network.allowedDomains` and `excludedCommands`.